Delete Skill on Google Cloud (Anthropic managed) goes to `claude.googleapis.com`, with the project and workspace ID written into the URL:

```bash
curl https://claude.googleapis.com/v1/projects/$ANTHROPIC_GOOGLE_CLOUD_PROJECT/locations/global/workspaces/$ANTHROPIC_GOOGLE_CLOUD_WORKSPACE_ID/invoke/v1/skills/$SKILL_ID \
    -X DELETE \
    -H 'anthropic-version: 2026-10-21' \
    -H "Authorization: Bearer $(gcloud auth application-default print-access-token)"
```

The location segment is `global`, and the usual `/v1/skills/$SKILL_ID` path follows `/invoke`. For authentication, the bearer token is the access token printed by `gcloud auth application-default print-access-token`.